# Case study: an alert from a bucket that nobody uses anymore

A team keeps customer-owned storage buckets for its Claude API organization; the Admin API calls such a bucket External Storage. Its workspaces stopped using one bucket, which now has the `draining` status. Later, the team's webhook endpoint received this:

```json
{
  "type": "event",
  "id": "whe_2b7e9d4c1a6f8035e2d9b6c3a0f51e84",
  "created_at": "2026-12-02T06:41:19.305127Z",
  "data": {
    "type": "external_storage.failed",
    "id": "estrg_01SDCCSbTxrXDpWc1phhtcfK",
    "organization_id": "org_011CZkZBj9RsYd3wNcHvKq6t"
  }
}
```

**Why the event was valid.** Anthropic checks buckets daily. The check includes every bucket that a workspace uses for Sealed Safety Data, plus every `draining` bucket. A failed check triggers `external_storage.failed`, and a later passing check triggers `external_storage.recovered`. The team received the event because its organization has organization webhooks, a beta feature, turned on.

**What the payload left open.** The `estrg_` ID identified the bucket. Nothing in the event explained the failure or named a workspace. The timestamp wasn't the time of the check either: `created_at` is the moment of Anthropic's first send attempt.

**Who else heard.** An engineer with the `admin` role got an email about the failure and was puzzled, since the subject was a bucket and not a key. For bucket failures and recoveries, Anthropic usually emails members whose role lets them manage encryption keys, and no key is needed to get these messages. Members who can manage keys usually get emails about customer-managed key failures and recoveries too.

**A gap found afterward.** The team had a third bucket that receives only Transcripts and Safety Cases. It had assumed that the same events watched it, but these events shouldn't be relied on for such a bucket.